The Security posture page in claude.ai carries two labels. In the **Organization settings** menu, its item reads **Security posture**, and the link points to https://claude.ai/admin-settings/security-center. Once the page opens, its heading reads **Security Center**. Both labels refer to the same page, where members with the right role see results and save attestations, provided that Security posture is available to the organization.